**When a proposed contractor engagement gets escalated**

An engagement expected to run past 12 months without a clear project endpoint gets escalated, as does one where the worker would supervise employees or hold significant budget authority. Escalation also follows when a contested prong of a test could change the classification, or when the team's config records an earlier misclassification settlement or audit. Core-business work in a strict-test jurisdiction must not proceed without counsel review. A team can add triggers of its own in `~/.claude/plugins/config/claude-for-legal/employment-legal/CLAUDE.md`. These rules belong to the worker-classification skill in Anthropic's claude-for-legal repository.